**Q: I'm building a chat view on the Python Agent SDK, and some user-side messages are things like task notifications that nobody typed. How do I tell where a message came from?**

Read the `origin` field of the `UserMessage`. Its type is `MessageOrigin | None`, and it records the message's provenance. The field is populated on injected turns, with task notifications and peer messages as examples.

```python
if isinstance(message, UserMessage) and message.origin is not None:
    print("origin:", message.origin)
```

Two cautions apply. A value of `None` means that the Claude Code CLI didn't attribute the message, so your view needs to handle that case as well. The field also requires Python Agent SDK 0.2.137 or later, so upgrade `claude-agent-sdk` if you're on an older release.